**Q: My Claude Code plugin eval printed something about "a plugin's permission hook approved calls". What is it complaining about?**

The `claude plugin eval` command, which runs a Claude Code plugin against a suite of test cases and scores the results, prints that message when the permission hook in question is a mod. A related wording says the hook "tried to allow calls". In both cases the mod answered `allow` for tool calls that the eval run's own permission check didn't allow.

The place to fix this is the mod itself. Open its `tool.check` handler, change it so that it stops allowing those calls, and then run the suite again.